**Q: Can I use Claude Skills through the API without any tools turned on?**

No. Claude Skills, the packages of instructions, executable code and resources that give Claude specialized capabilities, require the code execution tool to be enabled. With the `xlsx` Skill, for example, Claude uses code execution to create the Excel file. Include the tool in every request that uses Skills. In the Python SDK, with the beta API as of October 2025:

```python
response = client.beta.messages.create(
    model="claude-sonnet-4-6",
    max_tokens=4096,
    container={"skills": [{"type": "anthropic", "skill_id": "xlsx", "version": "latest"}]},
    tools=[{"type": "code_execution_20250825", "name": "code_execution"}],
    messages=[{"role": "user", "content": "Create an Excel budget file."}],
    betas=["code-execution-2025-08-25", "files-api-2025-04-14", "skills-2025-10-02"],
)
```

The `tools` line adds the tool, and the `code-execution-2025-08-25` beta enables code execution.